**Enter your bucket details: a step of Connect storage**

Entering your bucket details is the part of the Claude Console's **Connect storage** dialog that follows selecting **Amazon S3** and clicking **Continue**. It belongs to customer-owned storage setup for Enterprise Frontier Safeguards (EFS), which is in beta. The values describe a bucket that you will create: the AWS account ID and AWS region where it will be, and its name under **New bucket name**. Don't enter the name of a bucket that you already own.